Ask the Claude API for token usage up to 14:45 UTC with no time bucket, and the row reports an end of 14:00, because unbucketed reports from the beta endpoint `GET /v1/organizations/analytics/usage` cover whole hours and round the end down. Give no end at all, and the same rounding applies to whichever comes first: the current time, or 31 days after `starting_at`. With `time_bucket_width` set, each row instead ends where its bucket ends. The row field that carries this exclusive boundary, an RFC 3339 timestamp in UTC, is `ending_at`.